**Troubleshooting: Files API failures after an infrastructure change on self-hosted Claude Managed Agents**

These entries apply to the Files API preview on a self-hosted Claude Managed Agents server. The file store is the bucket or directory that holds each file's contents.

**Symptom: older files return a `500` error after you switched file stores.**

Check what kind of store held those files before the switch. A file remains in the store where it was first saved, so pointing the server at a new store does not bring the older contents along. When the earlier store was a directory, its files answer with `500`, and they keep doing so until you change the server back to that directory.

**Symptom: you moved from one bucket to another and older files are unavailable.**

Buckets behave differently from directories. The server is still able to read an earlier bucket, on the condition that it has access to it. Confirm that the old bucket still exists and that the server's access to it wasn't removed during the move. In either case, keep the earlier store after a change.

**Symptom: large or slow uploads fail when they pass through your proxy.**

Uploads go to `POST /v1/files`, and a proxy in front of the server has to accommodate them. Compare the proxy's configuration for that route with these four requirements:

1. Request bodies of 500 MB are allowed.
2. Requests lasting 50 minutes are allowed.
3. Buffering is turned off.
4. The idle timeout is longer than 10 minutes.

An idle timeout of exactly 10 minutes doesn't meet the fourth requirement, so raise it above that value.